A coordinator in Claude Managed Agents (beta) decides for itself when to delegate, so it needs plain-language direction on who handles what and on which tasks call for a workflow run. An example reads: "You coordinate engineering work. Delegate code review to the reviewer and test writing to the test agent. For a change across many files, start a workflow run that reviews them in parallel." The middle sentence assigns roster members, and the last sets the trigger for dynamic workflows. This text is the coordinator's `system` prompt.